Unsure where the setting belongs, a developer of a wedding-speech app tucks a "send it as you write" flag inside a tool's `input_schema`, next to the parameters.

For fine-grained tool streaming, which delivers tool input unbuffered and unvalidated, the Claude API expects `eager_input_streaming` as a top-level key of the tool, beside `name` and `description`. In the Python SDK the tool goes in `tools=[...]`:

```python
tool = {
    "name": "make_file",
    "description": "Write text to a file",
    "eager_input_streaming": True,
    "input_schema": {
        "type": "object",
        "properties": {
            "filename": {"type": "string"},
            "lines_of_text": {"type": "array"},
        },
        "required": ["filename", "lines_of_text"],
    },
}

with client.messages.stream(
    max_tokens=65536,
    model="claude-opus-5-6",
    tools=[tool],
    messages=[{"role": "user", "content": "Write a toast to toast.txt"}],
) as stream:
    final_message = stream.get_final_message()
```

Calling `client.messages.stream(...)` supplies the other requirement, a streaming request. The app should be prepared for speech input that arrives as partial or invalid JSON.